Preserved thinking is a Claude Platform behavior that applies to Claude Fable 5.2 (`claude-fable-5-2`). It concerns thinking blocks, the parts of a response that hold the model's thinking, in a conversation with multiple turns. The rule is that editing earlier turns of the conversation invalidates thinking blocks. Adaptive thinking is always on for Claude Fable 5.2, so the rule can't be sidestepped by turning thinking off.